Fatima administers Claude Code for an engineering department on an Enterprise plan. Leadership doesn't want a model reviewing Claude's actions in place of the developers while everyone is still learning the tool. So far she has only posted a wiki note asking people to avoid the hands-off option.

That option is auto mode, the permission mode in which a classifier model reviews actions so that routine prompts disappear. On Team and Enterprise plans it is available by default, so developers have it unless an administrator removes it.

Fatima can replace the wiki note with a managed setting. Setting `permissions.disableAutoMode` to `"disable"` in managed settings turns auto mode off for the organization:

```json
{
  "permissions": {
    "disableAutoMode": "disable"
  }
}
```

With this in place, `auto` is gone from the `Shift+Tab` cycle, and a session launched with `--permission-mode auto` begins in Manual mode.